# Backfilling history from the Claude Enterprise Analytics API

A first load into an empty warehouse needs a different plan from a nightly job. These steps are for a Claude Enterprise organization that has an Analytics API key with the `read:analytics` scope.

1. **Start at January 1, 2026.** The API offers data only for that date and later.
2. **Run two loops.** The engagement and adoption endpoints (user activity, summaries, projects, skills, connectors) typically trail by one day. Cost and usage data typically appears within 4 hours of the usage but might take up to 24.
3. **Walk engagement data day by day.** These endpoints return a per-day snapshot for the date you specify. Yesterday is typically ready by about 13:00–13:30 UTC. A backfill that finishes earlier in the day usually ends 2 days before the current UTC date.
4. **Walk cost and usage data in ranges.** Leaving out `ending_at` does not fetch everything up to today. The end defaults to 31 days after `starting_at` or the current time, whichever comes first, so a request that starts on January 1 stops at February 1. The last range in the loop can run past the response's `data_refreshed_at` timestamp, and data beyond that time is incomplete.
5. **Load projects from two endpoints.** Call both `/v1/organizations/analytics/apps/chat/projects` (classic projects) and `/v1/organizations/analytics/projects` (the new projects experience). They share no project IDs, and classic figures exclude usage in the new experience. An upgraded classic project can show up on both under two IDs that no field links.

The `usage_report`, `cost_report`, `user_usage_report`, and `user_cost_report` endpoints are legacy but still supported. For a new integration, load cost and usage through the Usage and Cost Analytics API.